An editorial, brand or professional ad captioned with QuickDesign calls for unanimated text with no highlight: white Inter in normal weight, size 60, 8 words to a line. `quickdesign video subtitle` provides that as `--style minimal`. A vertical reel or UGC (user-generated content) creator clip gets a single-word pop instead, with one bold white Montserrat word at size 100 at the bottom of the frame and a purple highlight. That look is `--style tiktok`.

```bash
quickdesign video subtitle ./final.mp4 --style tiktok -o ./final-subbed.mp4 --wait
```